**`stop_details.type` as the gate for resuming in Python**

`stop_details.type` tells Python code when to look for a token in Resumable Messages (Claude API, beta). For `"max_tokens"`, `"server_timeout"` or `"pause_turn"`, read `resumption`, and continue only if its type is `"available"`. The assistant message is appended only when there are complete blocks.

```python
from anthropic import Anthropic

client = Anthropic()
messages = [{"role": "user", "content": "Write a 20,000-word guide to caching."}]

with client.beta.messages.stream(
    model="claude-opus-5-6",
    max_tokens=32768,
    messages=messages,
    resumption={"type": "enabled"},
    betas=["resumption-2026-10-08"],
) as stream:
    paused = stream.get_final_message()

resumption = None
if details := paused.stop_details:
    match details.type:
        case "max_tokens" | "server_timeout" | "pause_turn":
            resumption = details.resumption

if resumption and resumption.type == "available":
    if paused.content:
        messages.append({"role": "assistant", "content": paused.content})
    with client.beta.messages.stream(
        model="claude-opus-5-6",
        max_tokens=32768,
        messages=messages,
        resumption={"type": "enabled", "token": resumption.token},
        betas=["resumption-2026-10-08"],
    ) as stream:
        resumed = stream.get_final_message()
```

This code resumes once.